**When did Anthropic cut the price of the Claude Team plan, and did customers have to wait for the new pricing?**

Anthropic announced the changes on January 28, 2026, in a post titled "Updates to Claude Team," and there was no waiting period: the company said the changes were available that same day. The update had two parts. Anthropic lowered Team plan prices, and it introduced an annual discount for premium seats, the higher-usage of the plan's two seat types (the other being standard seats). Anthropic gave its reason as making the Claude Team plan more accessible for growing teams, and it pointed readers to its Help Center for more information.